Optiver, Deloitte, and Factory reached the same result when they re-tested effort levels, according to Anthropic's article "How to evaluate new models." Each found that a new model at a lower effort setting matched or beat an earlier model at a higher one; in their tests the new model was Claude Opus 5.5 and the earlier one was Claude Opus 5. Effort settings determine how much a model reasons, checks, and explores before answering.